A data-cleaning agent for a retail analytics product runs on `claude-opus-5-6`. After every tool call, the developer appends a hand-written note such as "about 30,000 tokens left" so that the model knows when to wrap up.

Task budgets supply that signal from the server. When a request sets `task_budget` in `output_config` and includes the beta header `task-budgets-2026-03-13`, Claude receives a budget-countdown marker injected server-side throughout the conversation. The marker shows how many tokens remain in the current agentic loop, the work Claude does in response to one user message without tool results.

It updates as the model generates thinking, tool calls and output, and also as it processes tool results. Claude uses the figure to pace itself and finish gracefully. The developer can drop the notes and send this inside `output_config`:

```json
{ "task_budget": { "type": "tokens", "total": 64000 } }
```